`"canceling"` is the `processing_status` value on the batch object that comes back from `client.messages.batches.cancel(message_batch.id)` in the Anthropic Python SDK. The call belongs to the Claude Message Batches API, which runs Messages API requests asynchronously, and it cancels a batch created earlier. Anthropic's example passes a single argument, the ID of the batch, and then prints the status of the returned object.

```python
cancelled = client.messages.batches.cancel(message_batch.id)
print(f"Status: {cancelled.processing_status}")  # "canceling"
```